**Anthropic's sample for Kubernetes federation says 600 in the pod and 3600 in the rule. Is one of those a typo?**

Neither is. The example setup for Claude API Workload Identity Federation has two separate lifetime settings in two places. On the Kubernetes side, the projected service account token, the JWT that proves the pod's identity, uses:

```yaml
expirationSeconds: 600
```

Kubernetes rotates that token before the 600 seconds elapse. On the Anthropic side, the federation rule, which maps the pod's identity to an Anthropic service account, has its own lifetime alongside a scope and a workspace:

```json
"workspace_id": "wrkspc_...",
"oauth_scope": "workspace:developer",
"token_lifetime_seconds": 3600
```

You edit the first in the pod spec and the second in the rule. Project the pod's token with the audience and lifetime that your rule expects.